**Troubleshooting the Claude apps gateway Terraform module for AWS**

These symptoms arise with `examples/gateway/aws/terraform` in the anthropics/claude-code repository, which deploys Claude apps gateway to ECS Fargate.

**A `-target` warning appears during the first apply.** This is expected. The module creates the ECR repository but does not build or push the image, so after `terraform init` the sequence is `terraform apply -target=aws_ecr_repository.repo`, then the image build and push, then a full `terraform apply`.

**ECS tasks fail with `ResourceInitializationError`.** Check `oidc_client_secret` in `terraform.tfvars`. The tasks inject `latest` of that secret at start and fail when it has no version; Terraform creates both the secret and its version from this required variable. The same file must also set `region`, `vpc_id`, `private_subnet_ids`, `corporate_cidr`, `image_tag` and `acm_certificate_arn`, the certificate for the `public_url` host that the load balancer's (ALB's) HTTPS listener serves.

**`terraform destroy` refuses although `deletion_protection = false` is set.** The provider reads the value from state rather than config. Run `terraform apply` first, which records the change on RDS and the ALB and flips RDS to `skip_final_snapshot`, then destroy.

**A fresh apply fails with a secret name conflict.** The three Secrets Manager secrets have fixed names, and one deleted with the default 30-day recovery window keeps its name reserved until the window elapses. This follows a destroy made while `deletion_protection = true`, or a teardown of an older copy of the module. Clear the scheduled deletions, then re-apply:

```bash
for s in gateway-postgres-url gateway-jwt-secret gateway-oidc-client-secret; do
  aws secretsmanager delete-secret --secret-id "$s" --force-delete-without-recovery
done
```

A destroy with `deletion_protection = false` avoids the conflict, because it deletes the secrets immediately (`recovery_window_in_days = 0`).